Some teams have network, tooling or compliance requirements that call for agent execution to stay on infrastructure under their own control. Those teams are the intended users of Claude Code self-hosted environments, and they should expect to assign engineering staff to setup and continuing maintenance. For most enterprises, Anthropic's strong recommendation points the other way, toward hosted Claude Code, because it is operationally simple and leaves no infrastructure to run or maintain.